# Paths That Claude Code Treats with Extra Caution

Claude Code checks a file path before a tool touches it, and two kinds of path get special handling: those whose destination is unclear and those that lead to another computer.

**Unclear destinations.** Sometimes Claude Code can't work out where a path ends on disk, for example because its symlinks form a loop. The Read, Edit, and Write tools refuse the operation in that case. A second safeguard covers paths that change after approval: at the moment a tool opens the approved file, it confirms that the path still resolves to the place the permission check approved.

**Network paths.** A network path is one that can reach another computer. On Windows that is a UNC path such as `\\server\share\file`, and on macOS and Linux it is a `/net` automount path such as `/net/fileserver/notes.txt`. Merely looking up such a path can contact the host it names, and on Windows that contact can send the host your credentials. For this reason, a read from a network path by Claude's file-reading tools, such as Read, Grep, and Glob, gets a permission check of its own.

Shell commands go through a separate check. In Manual mode, a built-in set of read-only commands normally runs without approval, but on Windows a read-only Bash or PowerShell command still prompts when its arguments include a UNC path.

The permission mode changes the result for the file-reading tools:

| Mode | Read from a network path |
| :- | :- |
| `dontAsk` | Denied instead of prompting |
| `bypassPermissions` | Can run without the prompt |
| Plan mode, in an interactive terminal session with bypass permissions available | Can run without the prompt |